Oskar administers machines at a design software firm. He already restricts them to the firm's Enterprise Admin Console organization, but one department signs in through a separate claude.ai organization that delivers its own server-managed settings. He wants those settings to apply in full as the fleet moves to a newer Claude Code release.

On Claude Code v2.1.337 or later, the managed setting `allowedAdminConsoleOrgUUIDs` should also list each claude.ai or Claude Console organization whose server-managed settings should apply in full on the machine. Oskar adds the department's organization UUID next to the existing one, using the array form:

```json
{
  "allowedAdminConsoleOrgUUIDs": [
    "xxxxxxxx-xxxx-xxxx-xxxx-xxxxxxxxxxxx",
    "yyyyyyyy-yyyy-yyyy-yyyy-yyyyyyyyyyyy"
  ]
}
```

The key itself dates from v2.1.336 and doesn't limit claude.ai or Claude Console logins. He places it in the MDM policy if the machine has one, otherwise in a managed settings file.